Claude Platform on AWS has clients in eight SDK languages: Python, TypeScript, Go, C#, Java, Ruby, PHP and Rust. Each has its own install step and constructor for this Anthropic-operated access to Claude through AWS infrastructure. The `ant` CLI offers a ninth way in and involves no client construction. Once `AWS_REGION` and `ANTHROPIC_AWS_WORKSPACE_ID` are set, its commands go to the service, with `ant beta:worker` as the exception.